While tidying a policy file, Owen, an administrator at a retailer, started converting every server name to lowercase for consistency. One entry referred to a server that comes with an in-house plugin, where it is declared as `StockLookup`.

He should leave that capitalization alone. Among its changes for third-party (3P) deployments, which use the organization's own model provider, Claude Desktop v5.11492.0 (2026-11-12) updated the help for `orgPluginSettings` and `managedMcpServers`. The updated help said to write a plugin server's name exactly as the plugin declares it, capitals included.

Owen opens the plugin, copies the server's name from its declaration, and uses `StockLookup` rather than `stocklookup` wherever either setting names that server. He then compares the other plugin server names in both settings against their plugins, letter by letter.